An engineering manager asks Owen, who runs the company's Claude apps gateway, what one contractor spent on Claude Code two years ago. Owen looks in the gateway's database and finds nothing that old.

Per-person spending lives in the gateway's `spend` table. It holds period-to-date counters in cents for each principal, meaning each developer as identified by the OIDC `sub` that the identity provider assigns. A counter of 2500 therefore stands for $25.

Rows don't last indefinitely. The setting `admin.spend_retention_months` controls how long the table keeps them, its default is 13, and an hourly sweep enforces the window. With the default in place, two-year-old counters have aged out. If managers will want a longer look-back in future, `admin.spend_retention_months` is the setting for Owen to change.